**Q: What does a Stripe engineer have to do to get Claude Code running?**

Nothing in the way of installation or configuration, according to Scott MacVicar, who leads Stripe's developer infrastructure team. In Anthropic's customer case study on Stripe, he explained that the team came up with its own internal distribution mechanism. "It's pre-installed on everyone's laptop. It's pre-installed on everyone's development box," he said. Claude Code also arrives pre-configured with the rules, the tokens and the authentication. In MacVicar's words, it "just works out of the box so no one has to go make an account or read all the configurations." The infrastructure team handles that complexity so developers can focus on building.